# How Claude Tag Is Billed

Claude Tag, which puts Claude in Slack for organizations on Team and Enterprise plans, does not add a per-seat charge. An organization that brings Claude into Slack pays for the work Claude does there by usage, and that rule covers work in channels, in threads, and in group DMs.

Two terms describe the arrangement. The **usage balance** is an amount in the organization's billing currency, funded by an Owner of the Claude organization, and shared Slack work draws from it. The **spend limit** is a cap on how much of that balance Claude Tag can use in each billing period. One is the money available, and the other is the share of it that Claude Tag may consume.

One-to-one direct messages follow a different rule, and the rule depends on the sender. When a member has connected a Claude account, the DM runs on that person's own claude.ai account. It takes nothing from the usage balance, it follows the usual usage limits of that person's seat, and the organization's spend limit does not apply to it. When the sender has not connected a Claude account, the DM can draw from the usage balance, an arrangement that holds for a limited time.

Because the cost follows usage, a team learns its figure by measuring. The method is to run a pilot with a spend limit in place and to watch the per-channel breakdown on the usage page in admin settings, at https://claude.ai/admin-settings/usage/claude-tag. That breakdown shows the usage of each channel separately.